Oracle NetSuite and Infor M3 are the two ERP (enterprise resource planning) options for Anthropic's Claude for Manufacturing plugin, and a plant connects one of them. The NetSuite connector is enabled in Claude's connector settings and is read and write; the sign-in picks the account, so no account ID is entered. Infor M3 is added as a custom connector, using the MCP server address that the company's Infor administrator provides, and the plugin only reads from it.